An industrial-supply company plans a spare-parts matcher in which Claude returns part numbers and the company's code displays the matching records. The design relies on structured outputs, the Claude API feature that returns values in a schema, as the guardrail that keeps the matcher non-promptable, meaning bounded by limits that the product enforces. During design review, someone mentions that the company already uses a customer-managed key with Claude.

That detail needs checking before the build goes further. A customer-managed key turns off or changes some features, and structured outputs with some models is among them.

The developer should look up what the key turns off or changes, and confirm how that applies to the model chosen for the matcher. If structured outputs turns out to be unavailable or altered for that model, the planned output limit can't be counted on as designed.